**Q: Is there one official way to teach the AI Fluency Framework?**

No. Claude Academy's course on teaching AI Fluency lays out four approaches, and each is a different entry point suited to different student contexts and learning objectives:

- **Linear:** step by step from Delegation through Description and Discernment to Diligence, the framework's four competencies.
- **Non-linear:** starting anywhere and moving flexibly between competencies.
- **Focused:** a deep dive into one competency.
- **Two-loops (loop-based):** the framework taught as nested strategic and tactical processes.

Beginners do best with the linear approach, while more experienced students benefit from the other three. Pick according to your students' readiness, the time you have and your learning goals.